# Previewing an app in Claude Desktop's Code tab

Claude Code runs inside the Claude Desktop app as the **Code** tab, and it includes a built-in Browser pane. Claude uses that pane to check its own work: it can start a development server for your project, open it in the pane, and verify that its changes behave as intended. You can request a preview whenever you want one. SSH sessions are the exception, because Claude doesn't have the Browser pane's tools there.

Previews cover more than user interfaces. For a frontend web app, Claude takes screenshots, inspects the DOM, clicks elements, fills in forms, and fixes the issues it finds while you watch. For a backend server, it can test API endpoints, view the server logs, and iterate on problems that turn up.

The pane is also yours to use. You can interact with the running app directly, and the **Dev servers** menu in the pane's header starts a server, stops one, or stops all of them at once. In a local session the pane may still be closed after Claude launches a server. The chat shows a card for that server, and clicking **Open** on the card brings up the pane.

Claude writes the first server configuration itself, based on what it finds in the project. A project that starts with a custom dev command may need a correction, and the file to edit is `.claude/launch.json`.

A separate setting, **Let Claude use the built-in browser**, can be turned on or off. Look for it in **Settings > Code** or **Settings > Claude Code**.